**Crawl, walk, run in the AI-native SDLC article: what do they mean?**

They are three general maturity stages, distinguished by what people do. In Anthropic's "The path to an AI-native SDLC: where and how to start" (December 17, 2026), Crawl means people prompt. At Walk, people approve. Run is where people set limits and/or policies. A team uses the scale during Step 2, "Find your bottleneck," after identifying the stage of the software development lifecycle with the longest wait, to determine which maturity stage it is at currently and what its desired end state is.